**ZDR status of the advisor tool: eligible, with a Covered Models restriction**

The advisor tool is eligible for zero data retention (ZDR), with restrictions for Covered Models. It is a beta feature through which an executor model consults a higher-intelligence advisor model mid-generation. Covered Models, such as Claude Opus 5.6, require 30-day data retention unless the organization qualifies to use them with ZDR. That requirement holds when the Covered Model is the advisor too, and the request fails if the organization or workspace doesn't meet it.